**Checking my understanding: running pia-generation doesn't get our feature cleared, and a person still has to sign off?**

Correct. The pia-generation skill in the privacy-legal plugin of Anthropic's claude-for-legal repository does not approve the data processing that it assesses. Its list of what it does not do begins: "It doesn't approve the processing. A human signs the PIA." PIA stands for Privacy Impact Assessment, the document the skill drafts for a new feature, product or processing activity. The skill's default template ends with a recommendation and a sign-off line for a name and date, and the skill routes the draft to the sign-off process. Who approves PIAs is set in the plugin's configuration file, `~/.claude/plugins/config/claude-for-legal/privacy-legal/CLAUDE.md`.